A marketing operations manager at a mid-sized software company keeps hearing that AI can take over routine work, but she wants to see how people in her own role use it from week to week. Product demos haven't answered that for her.

Anthropic's webinar "Claude for Marketing Ops and Analytics" fits her question because its speakers do this job. Annabel Custer works in Campaign Operations at Anthropic, and Ian Chan works in Marketing Operations & Analytics at Anthropic. The two members of Anthropic's marketing team show the Claude Cowork workflows that they run every week. They cover two workflows: a weekly metrics report and a campaign ops intake process. The webinar is available on demand, on claude.com among the webinars.